**When would I pick `seedream-v4.5` instead?**

In the QuickDesign skill from the `quickdesign` plugin (anthropics/claude-plugins-community), Nano Banana 2 is the default image-edit model, and `seedream-v4.5` replaces it only when two conditions hold together. The user must be on a tight budget, and the edit must be a simple identity-pin, with no need for fidelity in fine print or brand text. A tight budget alone is not enough, and neither is a simple edit alone. The skill's reasoning is a trade-off between the two models: it says Nano Banana 2 handles brand text better but costs slightly more.